**Managed Agents on Bedrock, provisioned with Terraform: possible?**

*AWS shop. What can I define in code?*

Both pieces arrived in beta within days of each other. Claude Managed Agents launched on Amazon Bedrock on December 1, 2026. AWS operates that offering and bills your usage, and AWS IAM controls access to it.

Anthropic's Terraform provider (source address `anthropics/anthropic` in the Terraform Registry) followed on December 3, 2026. For Claude Managed Agents on Amazon Bedrock it could manage three resource types: agents, memory stores, and memories.

Keep Bedrock separate from Claude Platform on AWS when you plan, because the provider's coverage differs. On Claude Platform on AWS, and on Claude Models on Google Cloud (Anthropic managed), it could manage many of its organization and Managed Agents resources.